**Resource detection rules in an `ant apply` directory walk**

`ant apply`, part of the Anthropic CLI, counts something as a Managed Agents resource during a directory walk if any one of these holds:

- the file has a top-level `type:` key;
- the file sits directly in `agents/`, `environments/`, `memory_stores/`, `vaults/` or `deployments/`;
- the filename is, or starts with, `agent`, `environment`, `memory_store` or `deployment`;
- it is a directory holding a `SKILL.md`.

The filename rule looks at the leading word only. `agent.md` and `environment_staging.yaml` match it, while `staging-environment.yaml` does not.